Proposals and reports written for a client should sound like that client and reflect their particular situation. Claude can be set up for this in two parts. First, upload the client's brand guidelines, earlier deliverables and history of communication to one workspace. Second, write standing instructions that tell Claude to match the client's tone and draw on their context. In the Claude apps this workspace is a project, the standing directions are its project instructions, and the arrangement serves as a client account hub.